**So if Claude comes up with an extra practice problem while laying out a worksheet in k12-lesson-plan-creation, it can't just drop it on the page. It has to go into the lesson file too. Correct?**

Correct, and the order matters. Anthropic's `k12-lesson-plan-creation` skill treats `lesson.json` as the lesson's content. Its guide `claude-artifact.md` says that nothing students read or use belongs on a page unless it is in that file, with decoration as the exception. If Claude added something while designing, the guide tells it to put the addition in `lesson.json` and the plan first. An extra problem is something students read and use, so it falls under this rule.